**Q: Does `execution_identity` on a Bedrock agent lock every session into that IAM role? I read it as the role the sandbox runs under.**

Neither belief holds. In the Anthropic Terraform provider's `anthropic_beta_bedrock_agent` data source, `execution_identity` is the IAM role that a session of the Managed Agents agent can take when its create-session request names no role. Since a create-session request is free to name another role, the field places no limit on the roles that sessions use. It is also not the execution role of the session's sandbox. The value is an object of this shape:

```json
{"type": "aws_role", "role_arn": "<role ARN>"}
```

In Terraform, you read the ARN at `execution_identity.aws_role.role_arn`.